An animation studio wants its render-farm jobs to reach Claude Platform under non-human identities instead of borrowing a staff member's access. The infrastructure developer starts a setup script and reaches for the studio's Console Admin API key, the stored secret that already handles workspaces.

That key is the wrong tool for this script. In a Claude Console organization, only a token with the `org:admin` scope manages service accounts and federation. A Console Admin API key can't, despite otherwise reaching the whole organization.

The developer gets a token instead. A person at a terminal needs the admin role and signs in using the latest version of the `ant` CLI with the `org:admin` scope. An automated job whose platform has an identity provider uses Workload Identity Federation, where an admin creates a federation rule that grants the scope.